A data analyst has build results arranged as rows of `[character, color]` pairs and wants them shown as a colored grid in a Claude Code pane. The terminal's `Raster` element asks for one base64 string in `cells`, and he needs a way to get from his array to that string.

A short JavaScript helper in the mod does the packing. It expands each pair into three numbers (code point, color, background) and encodes them:

```javascript
const DEFAULT_COLOR = 0x01000000

function cellsOf(rows) {
  const numbers = rows.flat().flatMap(([char, color]) => [char.codePointAt(0), color, DEFAULT_COLOR])
  return new Uint8Array(Uint32Array.from(numbers).buffer).toBase64()
}

Raster({ key: 'grid', columns: 3, rows: 2, cells: cellsOf(rows) })
```

`DEFAULT_COLOR` fills the background slot with the terminal's default. The last line draws two rows of three cells, with `Raster` taken from `$.ui.resolve(e)`. He edits only `rows`, keeping each character one cell wide. Other apps have no `Raster` and need text.